**One logged call holding two date calculations**

A message log for Claude with Amazon Bedrock can show just one tool call for a query that needs two independent date calculations, such as adding 50 days and adding 100 days to March 12th, 2025. Inside that call are two sub-invocations, one per calculation, which effectively parallelizes the operations that would otherwise appear as two separate tool calls. This is the result of implementing a tool that invokes other tools, and the single call is addressed to `batch_tool`.